The Verbatim Quote Rule of `earnings-preview-single`, the S&P Global plugin's earnings preview skill, governs how management is quoted. Text inside `<blockquote>` tags must be copied word for word from the earnings transcript, filler words and sentence fragments included. Paraphrasing, rearranging, cleaning up or combining sentences from different parts of the transcript is not allowed there. When the exact phrase cannot be found in the transcript, the skill says to paraphrase in narrative voice without blockquote formatting.